**Q: I'm on Pro and hit my weekly limit earlier than usual after starting Claude Duet. I thought it was free?**

It carries no extra charge, but it does draw on your usage. During the research preview, Claude Duet comes included with Pro, Max, and Ultra plans. Its work counts against your plan's usage limits, meaning your weekly limits and any five-hour session limit, at the same rate as chatting in Claude. The likely reason for your early cutoff is background work. The morning brief and the check-ins that Claude Duet runs count as usage too, so you can reach your limits faster than you would by chatting alone.